`TracerProvider`, `SimpleSpanProcessor` and `ConsoleSpanExporter` together make a minimal OpenTelemetry setup that prints each span from the Anthropic Python SDK to the console. The first class is imported from `opentelemetry.sdk.trace`, the other two from `opentelemetry.sdk.trace.export`, and `trace` comes from `opentelemetry`. The exporter is wrapped in the processor, the processor is added to the provider, and the provider is registered. Run the block before the first Claude API call to be traced.

```python
from opentelemetry import trace
from opentelemetry.sdk.trace import TracerProvider
from opentelemetry.sdk.trace.export import ConsoleSpanExporter, SimpleSpanProcessor

provider = TracerProvider()
provider.add_span_processor(SimpleSpanProcessor(ConsoleSpanExporter()))
trace.set_tracer_provider(provider)
```